**Q: My team makes multi-episode brand content, and we need characters to look the same from one piece to the next. Does OpenArt have anything for taking a whole project through production like that?**

The feature to look at is Director mode, OpenArt's end-to-end production option, which takes a project from idea to final cut. OpenArt's Claude Marketplace listing says that Director mode creates ads, brand films, series, social content and product launch videos. On your specific concern, the listing claims that this work comes out with consistent characters, products and brand details. Series and brand films are both named among the supported kinds of output.